Claude Opus 4.5 reached Claude Platform on November 24, 2025. Anthropic called it its most intelligent model at that time, one that combined maximum capability with practical performance. The launch named three kinds of work as ideal fits: advanced agents, professional software engineering, and complex specialized tasks. Coding, vision, and computer use each showed step-change improvements, and the model came at a more accessible price point than the Opus models released before it.